**Superclock: A Claude Plugin for iPhone Alarms**

Superclock is a plugin listed in the Claude marketplace. Its listing describes it in one line: "Real alarms on your iPhone, set from a conversation." The alarms end up on the person's iPhone, while the request for them is made in a conversation with Claude. The listing offers an "Add to Claude" link.

The plugin has two kinds of parts. One is a connector, the piece that links Claude to an outside service. It carries the same name as the plugin, Superclock, and it connects to `mcp.superclock.app`. The other parts are skills, each a named unit whose description says what it covers and when it should be used. Superclock includes three of them: `superclock-alarms`, `superclock-cannot-do` and `superclock-onboarding`.

The skill `superclock-alarms` covers more than its name suggests. Its scope has five areas:

1. Alarms: setting, changing and removing real alarms on the person's iPhone.
2. Timers: starting and stopping them.
3. App limits: setting limits on time spent in apps.
4. Changes: seeing them and undoing them.
5. Feedback: sending it.

A person who wants an alarm moved, a timer stopped or an earlier change reversed is therefore asking for something within `superclock-alarms`. The names of the other two skills indicate their subjects, which are the things Superclock cannot do and the setup of Superclock.